**What breaks an `mcp_server_url` match**

`mcp_server_url` ties a Claude Managed Agents vault credential to one MCP (Model Context Protocol) server, and three differences break that tie: a different path, a different subdomain, or a non-default port. For instance, a credential keyed to `https://mcp.linear.app` does not match a server declared at `https://mcp.linear.app/mcp`, because the paths differ. When no credential matches the server's URL, the platform still attempts the connection, but it does so unauthenticated.